**Stored names in a Claude Tag Bundle**

A stored name is the name that a Bundle recorded for a repository as of the last change to the list holding it. In the Claude Tag API (beta, Claude Enterprise only), it affects when a former repository name is accepted. These requests don't update stored names:

* A request that changes nothing.
* A request that only removes entries, if the organization stores data outside the US.
* A request that only removes entries, if the organization uses, might use, or couldn't be checked for a customer-managed encryption key (CMEK).